**Opening Claude Code and referencing files from a JetBrains editor**

To point Claude Code at a file without typing a reference such as `@src/auth.ts#L1-99` by hand, a developer using the Claude Code JetBrains plugin presses `Alt+Ctrl+K` on Linux or Windows, or `Cmd+Option+K` on a Mac. To bring up Claude Code itself while editing, Windows and Linux users press `Ctrl+Esc` and Mac users press `Cmd+Esc`. The Claude Code button in the IDE's interface offers a mouse alternative for launching.